**Comparison: setting up ai-governance-legal with and without seed documents**

Part 5 of the cold-start-interview skill, in the ai-governance-legal plugin of Anthropic's claude-for-legal repository, runs 3-4 minutes and asks which "seed documents" a company has. Five kinds are requested: an AI or acceptable use policy, a prior AI impact or risk assessment, key vendor AI agreements or AI addenda, a model inventory or AI system register, and an allowlist or blocklist (approved tools, prohibited tools or a tiered approved vendor list). A rough assessment counts, and so does an inventory kept in a spreadsheet. The interview then goes one of two ways.

**With documents.** Claude is instructed to read what is shared and draw specifics from it. A prior impact assessment, for example, yields a template made of its section headings, its depth of analysis, the format of its risk statements and its picture of mitigation. That template becomes the default output format for the aia-generation skill. A model inventory yields a list of every AI system in production, which Claude checks against whether each system had an impact assessment. Those without one make up the backlog.

**Without documents.** The skill treats this as fine and not unusual. Claude builds a baseline version of the practice profile, the file that describes the team's AI governance practice for the plugin's other skills, using the interview answers. Every section that comes from the user's statements rather than from a reviewed document is flagged, and Claude tells the user that those flagged sections need the hardest checking.

The difference lies in what the profile rests on: reviewed company documents in the first case, and the user's own account, marked as such, in the second.